**Reasoning, a message and tool requests in one Claude response**

A response that stops to call tools can also contain reasoning and prose for the user. In a Claude Cookbook run with adaptive thinking, Claude Sonnet 5.5 first thought about the two lookups it needed, next told the user it would run both, and then issued the two calls, all within a single response whose stop reason was `tool_use`. Counted in order, that was four content blocks, of the types `thinking`, `text`, `tool_use` and `tool_use`. All four belong in the conversation history, unchanged and in that order.